**`stop_reason`, `stop_sequence` and `usage` in the sample vision reply**

`stop_reason` is `"end_turn"` and `stop_sequence` is `null` in the sample response to Anthropic's vision example for the Claude Messages API. The request sent `claude-opus-5-6` one image with the question "What is in the above image?". `usage` reports 1030 `input_tokens` and 350 `output_tokens`, and `content` has a single `text` block whose description uses Markdown formatting. The text is shortened here:

```json
{
  "content": [
    {"type": "text", "text": "This image is a beautiful minimalist/flat-design illustration of a sunset landscape. ..."}
  ],
  "model": "claude-opus-5-6",
  "stop_reason": "end_turn",
  "stop_sequence": null,
  "usage": {"input_tokens": 1030, "output_tokens": 350}
}
```